`request_id`, `session_id`, `agent_id`, and `environment_id` are among the sources that fill a header value in `inference.headers`, the headers that a self-hosted Claude Managed Agents server adds to model calls. They supply, in order, the model call's ID, the session's ID, the ID of the session's agent, and the ID of the session's environment. Name a source with the form `{ from: <source> }`, as in this entry with an example header name:

```yaml
x-session: { from: session_id }
```

These values are meant for metering usage by agent or person. On a subagent's calls, `agent_id` still gives the session's agent.